Oksana inherited a Zoom Team Chat project from a colleague. It keeps one settings file per mode, all the credentials are filled in, and yet the deployed app fails. She is about to start rewriting the sign-in code.

The Team Chat troubleshooting guide in the partner-built Zoom plugin for Claude (anthropics/knowledge-work-plugins) describes this case: the credentials exist, but the wrong `.env` file is loaded. An `.env` file holds the app's environment variables. If an app keeps per-mode env files, for example `project/team-chat-api/.env` and `project/chatbot-api/.env`, the runtime has to load those files explicitly.

The guide also sets an order of work. Oksana should verify the loaded config via a health/config endpoint before she debugs the OAuth logic, which is the app's authorization code. That check shows whether the running app has the values she expects.